**Session `budget` and the update call**

`budget`, the optional spending cap on a Claude Managed Agents session (beta, header `managed-agents-2026-04-01`), is create-only. Session update, `client.beta.sessions.update` in Python and TypeScript, can change a budget that exists or remove it, but it cannot add one. A session created without the field therefore never gets a cap. The field belongs in the create body:

```json
{
  "agent": "agent_abc123",
  "environment_id": "env_abc123",
  "budget": {
    "type": "limit",
    "max_list_cost": { "amount": "500", "currency": "USD" }
  }
}
```

The `amount` is in cents, so this cap is $5.